A computer science student, Yuki, is adding video meetings to an Android class project. She has several pieces of code working separately but is unsure which must run first.

The Meeting SDK Android runbook in the partner-built Zoom plugin for Claude sets out a four-step lifecycle order for the Zoom Meeting SDK. First, initialize the SDK and register event handlers. Second, authenticate the SDK session or token. Third, join or start the meeting or webinar with role-appropriate credentials. Fourth, handle in-meeting events and network/media state updates.

Yuki can compare her code with that sequence. Her handlers belong in the first step alongside initialization, ahead of authentication. Her join call comes third, and the runbook's quick probes include confirming that init and auth succeed before any join or start attempt is made.